Google's remote MCP servers, such as the BigQuery server, are contacted directly from the user's device when Claude Desktop is deployed on third-party inference. Because of that direct link, each user's Google tokens remain on the device, and Anthropic's infrastructure carries none of the Google data. One qualification matters: anything Claude reads through these servers becomes part of the conversation, and the conversation is sent to the organization's inference provider.